Henrik works on a mobile app whose front end and back end live in two separate directories. He wrote a shortcut meant to start a Claude coding session on both at once, listing the two paths one after the other. When he clicks it, only the front-end directory, the one he listed first, gets used.

That matches how Claude Desktop handles the deep link `claude://code/new`, the URL that opens Claude Code in the desktop app. Its optional `folder` parameter is an absolute path to use as the working directory, and currently only the first `folder` value is applied. Henrik's fix is to make two shortcuts, each with a single URL-encoded path in this form:

```
claude://code/new?folder=%2FUsers%2Fme%2Frepo
```

Claude Desktop asks him to confirm the folder before using it. The dialog appears every time, even for a folder he trusted earlier, because folders arriving through links are treated as untrusted.